**cURL for the Compliance API organization list, and the response shape?**

*I'm defining a database table and want the exact call plus the field names that come back.*

With your Compliance Access Key (scope `read:compliance_org_data`) in `ANTHROPIC_COMPLIANCE_ACCESS_KEY`, run this cURL command:

```bash
curl --fail-with-body -sS \
  "https://api.anthropic.com/v1/compliance/organizations" \
  -H "x-api-key: $ANTHROPIC_COMPLIANCE_ACCESS_KEY" \
  -H "anthropic-version: 2026-10-21"
```

The body has three top-level fields: `data`, `has_more`, and `next_page`. Each record in the `data` array carries `uuid`, `name`, `created_at`, and `organization_type`, which gives you four columns:

```json
{
  "data": [
    {
      "uuid": "5a1b2c3d-4e5f-6789-abcd-ef0123456789",
      "name": "Acme API",
      "created_at": "2025-07-15T14:30:00Z",
      "organization_type": "claude_platform"
    }
  ],
  "has_more": false,
  "next_page": null
}
```

The other two fields, `has_more` and `next_page`, drive pagination.